A baker picked a five-picture carousel layout for her wedding cakes, but her campaign brief includes just one photograph.

The canva-creator skill in Anthropic's small-business plugin surfaces this gap before any design is made. It has Claude build a gap table with one row per slot per design, where a slot is a place in the Canva template for an image or text. The columns are date, slot name, slot kind, available asset and status, so an unfilled image slot shows as **MISSING**.

When a template has more image slots than the brief has photos, Claude pauses and offers three choices: reuse the same photo across all slots, send more photos as file paths, or pick a simpler template with fewer slots. No generation calls happen until she picks, because empty slots produce designs full of Canva's default landscape placeholders.